**Two host lists and the built-in browser**

A network administrator set `builtinBrowserDefaultDomainPolicy` to `block` for Claude Desktop's built-in browser. An old supplier site still sits in `builtinBrowserAllowedDomains`, and he never cleaned it up because `allowedEgressHosts` left the site out. He is now preparing an update.

That omission stopped protecting him in Claude Desktop v20.12914.0 (2026-12-31). In third-party (3P) deployments where the default policy is `block`, that version let Claude open sites in `builtinBrowserAllowedDomains` even if `allowedEgressHosts` leaves them out. Administrators should check the allowed list before updating.

He has two ways to keep the supplier site closed. He can remove it from `builtinBrowserAllowedDomains`, or he can add it to `builtinBrowserBlockedDomains`.